Anita Musa sees `my-server` listed in `mcpdo` and assumes she is already connected to it. She can't tell whether the list shows servers she could reach or servers that are live right now.

`mcpdo`, the experimental MCP command-line client in `@modelcontextprotocol/inspector`, separates the two. The `servers/list` and `servers/show <name>` commands read entries from the catalog file on disk, so they describe what she could connect. The `connections/*` commands report what the background daemon, `mcpdod`, is holding at this moment.

```bash
mcpdo servers/list             # saved entries, read from disk
mcpdo servers/show my-server   # one saved entry
mcpdo connections/list         # open connections in the daemon
```

If `my-server` appears under `servers/list` but is missing from `connections/list`, Anita has not connected it yet and runs `mcpdo connect my-server`.